**Matching a setup failure to a Claude Desktop on 3P guide**

A failed deployment of Claude Desktop in third-party inference mode may show the claude.ai sign-in screen or a configuration error. The download of the workspace or Claude CLI may fail. Security controls account for two more cases: Windows security policy blocking the workspace, and endpoint security software blocking chats, tasks, and Code sessions. In the sixth case, Claude crashes repeatedly once a new version has been installed. Each of these six installation or setup symptoms has its own entry in the Claude Desktop on third-party (3P) troubleshooting guides.